**Q: Workflows sound like the simple option on the Claude API, so I figured they'd need less design time than an agent. Right?**

It's the other way around: workflows require more upfront planning and design work than agents. A workflow is a predefined series of calls to Claude, so you have to break the big task into smaller subtasks, settle the exact sequence and know the inputs to the flow before it runs.

With an agent, you supply a set of basic tools and Claude formulates the plan for each task. Agents are harder elsewhere, since they are more challenging to instrument, test and evaluate. Workflows, for their extra planning, offer more predictable and reliable execution and much easier testing.